A small-business owner planning a week in New York asks whether a hotel comparison tool in Claude really finds lower rates than the big booking site he already uses, or whether that is just a slogan.

The evidence available is LetsFG's own. On its Claude marketplace listing, the LetsFG plugin says that in its last check it compared 15 well-known hotels in Paris and New York against a major booking site. The comparison used the same dates and the same guests, with taxes included. LetsFG reports that it was cheaper on all 15 hotels, typically by 20%. The figure comes from the company's own test of those two cities and those 15 hotels, and the listing does not name the booking site it was measured against.